**`build_tools` and presentation extensions (anthropics/commerce-agents)**

`build_tools` in the anthropics/commerce-agents repo rejects a `PresentationExtension`, the object that adds a vertical-specific UI component, when its name collides with a built-in presentation component. An extension for a shopping agent therefore cannot be called `present_products` or `checkout`, for example. Once added, an extension's bytes join the cached tool list, a topic that the commerce-builder plugin covers in its commerce-prompt-caching skill.